Trying many ideas in little time is easier when Claude is not working on visual detail, according to Anthropic product designer Nate Parrott. His suggestion holds for moments when fidelity is unimportant: ask for wireframes before anything more polished. He gives two reasons, namely that they come back much faster and that Claude's attention stays on higher-level structure. The tip, "Wireframe first when fidelity doesn't matter," appears among his July 2026 best practices for Anthropic's Claude Design.